**The `s3_mount` resource of a Bedrock session**

`s3_mount` is the type of the entry in the `resources` array of Anthropic's example Managed Agents session on Amazon Bedrock, returned by the Claude API's beta Archive Session endpoint. The entry pairs an Amazon S3 location (`s3_uri`, `region`) with a `mount_path` and a `mount_as` value:

```json
{
  "id": "sesrsc_011CZkZB2nPq8yVxKdE4wQ1b",
  "created_at": "2026-03-15T10:00:00Z",
  "description": "The finished claim report",
  "instructions": null,
  "is_output": true,
  "mount_as": "read_write",
  "mount_path": "/mnt/outputs",
  "region": "us-east-1",
  "s3_uri": "s3://acme-agents/outputs/sesn_011CZkZAtmR3yMPDzynEDxu7/",
  "type": "s3_mount",
  "updated_at": "2026-03-15T10:00:00Z"
}
```